**Worked example: a Google Cloud Storage outage under Enterprise Frontier Safeguards**

A team uses Enterprise Frontier Safeguards (EFS, beta) with a Google Cloud Storage bucket as customer-owned storage. The bucket receives Sealed Safety Data, meaning prompts, responses, and model reasoning encrypted in Anthropic's format. On Monday at noon the bucket stops working, and a request sent at that moment can't be written.

**Monday afternoon.** Applications still get responses, because requests to the workspace keep working during a grace period of up to 24 hours. Anthropic retries the failed write. An engineer notices the failure and tells the Anthropic account team immediately, since data that never reaches the bucket will be deleted.

**By Tuesday around noon.** The grace period, at most 24 hours long, has run out. From then on Anthropic might refuse requests to the workspace.

**Wednesday around 10 a.m.** About 46 hours have passed since the request. The bucket needs to be restored within this window, with each workspace kept on it, or the team can lose the unwritten data. A colleague proposes moving the workspace to a different bucket, and the engineer declines because recovery depends on staying on the original one.

**By Thursday around noon.** About 72 hours after the request, Anthropic has stopped retrying and then deletes whatever remains unwritten. Nobody can recover that data, and it was never sent to Anthropic-managed storage as a fallback.

The deadline the team works toward is the 46-hour mark. The 72-hour mark describes when retries have ended, and a repair made between the two can still lose data.